Advanced planning and agentic coding capabilities, a focus on safety and reliability, and "compatibility with our workloads" were the grounds on which one financial institution said it selected Anthropic's Claude. The selection made Claude one part of the institution's AI-powered Developer Platform. The institution that gave these reasons is Citi.